An open-source maintainer lets Claude Code work in his repository, but he wants a moment to decide before any commits are sent to the remote. He is looking for an example showing that Claude Code can be made to pause and ask.

Anthropic's changelog announcement of Claude Code mods shows this case. Its illustration is a mod that holds `git push` and raises a "Push guard" question in the terminal. Mods are small TypeScript functions that hook into actions such as calling a tool and run before, after, or instead of them, and blocking a tool call is among the things Anthropic lists that a mod can do. The maintainer could ask Claude Code to write a mod along these lines, and Claude Code can install and hot reload it in his session. Mods aren't sandboxed, so any he takes from others should come from trusted sources.